Two attempts to build a research tool for sales engineers at World Wide Technology (WWT) failed under traditional delivery, as Marc DeSantis of WWT's AI Center of Excellence recounted in Anthropic's case study. The third try succeeded because business teams used Claude to shape the tool themselves. It now does the research behind customer engagements so that sales engineers can give more of their time to talking with the customer. WWT calls the tool market scan.